Suppose a streamed Messages API call to Claude Opus 4.6 on Amazon Bedrock's `bedrock-runtime` endpoint fails with status 400 once `thinking-display-titles-2026-12-01` is added. That rejection is a known possibility there for Claude 4.6 and earlier models, a group that also includes Opus 4.5, Sonnet 4.6 and Haiku 4.5. The remedy is to omit the header and choose another display value. All four models are nonetheless listed as beta for the feature behind the header: thinking titles, the short status lines sent while Claude thinks.